**Q: Claude's prompt in Slack offers "Allow" and "Allow with review." Which one should I pick if I want to see things before my teammates do?**

Pick **Allow with review** if you want to see everything first. This prompt appears when Claude Tag wants to use your personal connectors, the tools on your own claude.ai account, in a Slack channel. **Allow with review** starts the work and shows you every result for approval before it posts to the channel. **Allow** starts the work in auto mode: Claude uses your connectors as the task needs them, checks with you before posting anything that looks sensitive, and posts the rest directly. The sensitive-content check behind **Allow** is a screen and not a guarantee.